A poster print shop has Claude look over customer artwork before printing. The files are often enormous, so each embedded image block sets `"oversized_image": "error"`. The shop's pipeline measures a request first and sends it second, and the developer is puzzled when the measuring step rejects one banner design outright. She had expected a number there and any complaint about the image later.

The rejection is expected behavior. Claude's token counting endpoint, `messages/count_tokens`, treats the setting the same way as the Messages API: an embedded image block with `"oversized_image": "error"` is rejected at count time exactly as the Messages API would reject it.

The pipeline should therefore handle that rejection around the counting call too. It also tells the shop early, before the message is created, that the Messages API would turn the same image away. Images must be embedded as base64 for counting to work at all.